**Refreshing Google Cloud credentials automatically**

Someone using Claude Code with a Google Cloud provider, for instance Google Cloud's Agent Platform, renews Application Default Credentials on their own unless a refresh command is configured. To hand that job over, they supply their own shell command, which Claude Code executes on discovering that the credentials are expired or fail to load. Any settings file can carry the command, as a string under the key `gcpAuthRefresh`:

```json
{
  "gcpAuthRefresh": "gcloud auth application-default login"
}
```